The dashboard for a game studio's provisioning job marks every `503` as "failed, nothing changed." Later a developer finds that some of the repositories from a "failed" run are attached to the studio's Claude Tag Bundle anyway.

That outcome is possible in the Claude Tag API (beta, for Claude Enterprise organizations only, header `anthropic-beta: experimental-claude-tag-2026-10-21`). What a `503` means depends on which Bundle list the request was for:

- **Repositories:** GitHub failed or refused Claude's requests, or Anthropic couldn't complete a check. Part or all of the change might have been stored.
- **Plugins:** Anthropic couldn't read the list or complete a check. The change might have been stored.

A better label for these runs is "outcome unknown." The job reads the list again to learn the actual state before deciding whether a retry is needed.